Splitting workloads across workspaces lets an organization use Claude Opus 5.6 while keeping Legacy ZDR (any zero data retention arrangement other than Enterprise Frontier Safeguards ZDR) for other work, in the case where that arrangement doesn't extend to the model. Workloads that need Legacy ZDR go in one workspace, running on a model with no retention requirement. Calls to Claude Opus 5.6 go in another. The separation is necessary because enabling 30-day retention applies to a whole workspace.